**Q: Opus 4.6 in Claude Code on Pro. How do I get the 1M window?**

Two steps are involved on Pro. First, usage credits must be enabled, since the Pro plan requires them for access to the 1M token context window of Claude Opus 4.6 in Claude Code. Second, use the `/model` command in Claude Code and select this model:

```
claude-opus-4-6[1m]
```

The selection step applies on every paid Claude plan (Pro, Max, Ultra, Team, Enterprise), because `claude-opus-4-6[1m]` is how the 1M window is made available for Opus 4.6. The usage credits condition for this model is specific to Pro. This 1M option belongs to Claude Code: Claude Opus 4.6 has 500K tokens in chat and 200K tokens in Claude Cowork.